Who pays for a request and whose terms govern it can be two different organizations. A customer who stops supplying their own Claude API key can still be the one billed, while the request runs in your organization, under your rate limits and your data terms. Whatever the customer has in the way of CMEK (customer-managed encryption keys), an IP allowlist, zero data retention, or a BAA (business associate agreement) doesn't extend to it. That split is how Linked billing works in the Claude Platform OAuth beta.